A developer building a chat companion for a language-learning app notices that each turn uploads the entire lesson transcript again, and lessons run long. She already has her own request code and would rather keep it than adopt a new helper class.

Message threads, a beta feature of the Claude Messages API, fit here. A thread keeps the conversation on the server for a short time, so later requests carry only the new messages. The SDK's thread helper is optional. She can call the ordinary `client.beta.messages.create`, list the beta in `betas`, and include the `thread` field on each request of the thread. The first request in Python looks like this:

```python
reply = client.beta.messages.create(
    model="claude-opus-5-6", max_tokens=16000,
    messages=[{"role": "user", "content": "Let's practice ordering food."}],
    thread={"type": "create"},
    betas=["message-threads-2026-08-12"],
)
```

With cURL, the same value, `message-threads-2026-08-12`, goes in the `anthropic-beta` header on every request of the thread.